Two Claude Managed Agents sessions can both find a memory store (public beta, persistent text documents) at `/mnt/memory/<store-name>/` and still be looking at different kinds of directory. If the files were downloaded and are reconciled with the store periodically, with the store's version winning whenever the two conflict, the session is running on a `self_hosted` environment and holds a synced local copy. If the directory is a live view of the store, the session is on a cloud sandbox, which uses a FUSE mount.